Claude in Chrome, Anthropic's browser extension, takes three steps to start using: install it from the Chrome Web Store, sign in, and open the side panel. On Enterprise plans the extension is off by default. Admins on those plans can turn it on, and they can limit it to approved domains.